**Q: There's a line in my Claude Code conversation saying a background agent `was carried into this session and not resumed`. What does that mean, and do I need to do something about it?**

The notice names a background subagent that isn't running in this session. You don't need to relay it, because Claude sees the notice and replies on its own.

Read Claude's reply first. If you still need that subagent's work afterward, ask Claude for it in the conversation. For example, if the named subagent was reviewing test failures and you still want those findings, send a message such as "I still need the test failure review from that subagent." If the work no longer matters, you can carry on with the session.